Yuki, a project manager at a game studio, has finished bringing the art and writing teams onto Claude Enterprise and is about to start with the next group. She senses that some things went well and others stalled, but the lessons exist only in scattered chats. Anthropic suggests that Claude Enterprise administrators consider a brief retrospective, a short look back, at each phase of the rollout.

The retrospective asks three questions:

- What use cases emerged?
- What barriers remain?
- What should change for the next phase?

Yuki can gather the team leads for a short meeting, take the questions in order, and carry the answers to the third one into her plan for the next group. The exercise is meant to be brief and to recur at each phase, as one of the feedback loops that long-term adoption depends on.